The founder of a board-game rental service has no scheduled job checking access records, and asks whether the records stop being kept without one. An outside auditor has also offered to look at a handful.

Checking is optional. Once Access Transparency is enabled for an eligible organization on Claude Platform, Anthropic maintains its transparency log (beta), a signed and append-only record of Access Transparency events, whether or not anyone verifies it. Verification is the way an organization examines the log for itself.

The auditor can do the work independently. Given an API key with the Activity Feed scope and a sample of events from the founder, the auditor follows the same verification steps. `axt-verify events FILE`, part of Anthropic's open-source verifier, accepts such a sample and proves that each event is still committed in the log under the current checkpoint.